**Writing my own meeting event listener for the Zoom Windows Meeting SDK. Apart from the status callback, which methods does the Zoom plugin's sample class override?**

`MyMeetingListener`, the `IMeetingServiceEvent` class in the Zoom plugin's Windows Meeting SDK guide, puts its logic in `onMeetingStatusChanged` and gives the other overrides empty bodies. The last one, `onAppSignalPanelUpdated`, sits inside `#if defined(WIN32)`.

```cpp
void onMeetingStatisticsWarningNotification(StatisticsWarningType type) override {}
void onMeetingParameterNotification(const MeetingParameter* param) override {}
void onSuspendParticipantsActivities() override {}
void onAICompanionActiveChangeNotice(bool active) override {}
void onMeetingTopicChanged(const zchar_t* topic) override {}
void onMeetingFullToWatchLiveStream(const zchar_t* url) override {}
void onUserNetworkStatusChanged(MeetingComponentType type, ConnectionQuality quality,
                                unsigned int userId, bool uplink) override {}
#if defined(WIN32)
void onAppSignalPanelUpdated(IMeetingAppSignalHandler* handler) override {}
#endif
```

That makes seven unconditional empty overrides plus the one compiled only when `WIN32` is defined.